When an owner's CRM, the tool that tracks leads and customers, lacks a Cowork connector, Claude can still proceed in two ways in an onboarding example from Anthropic's Small Business plugin. Linking the CRM through Zapier takes about ten minutes and lets lead scoring and drafted follow-ups run from inside it. Alternatively, the owner exports leads as a CSV each time a call list is wanted, and Claude works from that file. Pipedrive is the CRM in this scenario, labeled Branch B of the smb-onboard skill's example.